**Q: Yesterday Claude built me a great little mod in Claude Code. I opened a fresh session today and it's missing. Did I lose it?**

A mod that Claude wrote loads only in the session that made it, so a new session won't have it. The files sit in that session's mods folder, which is `~/.claude/dev-mods/` followed by the session's ID.

They won't stay there forever. Claude Code deletes a session's mods folder once it is older than the `cleanupPeriodDays` setting. To keep the mod, copy its directory out to a place of your own, such as `~/mods/git-branch`. You can then load it in a session you start with `claude --plugin-dir ~/mods/git-branch`.